**Earlier `.pkg` and `.dmg` installs of Claude Desktop on macOS**

A Claude Desktop `.pkg` earlier than 7.37095.0, or a copy placed in `/Applications` from the `.dmg`, leads macOS to ask a standard user for an administrator's name and password before an update installs. The fix in a third-party (3P) deployment is to deploy the `.pkg` of Claude Desktop 7.37095.0 or later. That `.pkg` must be at least as new as the app on the Mac, because macOS leaves a newer app unchanged and still reports that the install succeeded.